**Tool definitions are just configuration, right? I left them out of my Claude API cost estimate.**

Put them back in. Tool schemas take up tokens in Claude API requests, so a cost profile built from your code should count how many schema tokens you send.

After counting, ask a second question: does every request need every tool? Suppose your application attaches one shared tool list to all calls, including simple requests that could only ever use one of the tools. The profile should flag that pattern. You find it by reading the request-building code, checking where the tool list is attached and comparing it with what each type of request does.